**Troubleshooting: Claude Tag isn't answering Stripe questions**

*Symptom.* An admin has added the Stripe connector to Claude Tag, but Claude does not seem to use Stripe when someone asks about billing or a subscription.

**Check the channel.** Claude answers billing and subscription questions through Stripe in channels where the connector is on. Confirm that the channel you are testing in is one of them.

**Check whether the connector is live.** In a channel where the connector is on, start a fresh thread and ask:

```text
@Claude what can you access from this channel?
```

Look for Stripe in the reply. It appears in that list once the connector is live. Run this test in a new thread, not in a conversation that was already going.

**Check the age of the thread.** New threads pick up the Stripe connector without any prompting. An existing thread needs one extra step: ask Claude to use the service by name. For example:

```text
@Claude use Stripe to check this subscription.
```

**Check for the plugin.** The connector is meant to be used together with the Stripe plugin from Anthropic's plugin marketplace, so that Claude knows how to call Stripe's API. If nobody has added it, open the **Skills and plugins** tab in the Claude Tag admin settings and add the plugin there.